**Where closing results land after a failed request**

A request to the Claude Messages API can fail while async tools, which run in the background, still have calls in progress. The loop stops without storing a response, and the results that end those calls join the `user` message of tool results already at the end of the history. A response that stopped early leads to the same outcome. So does a response with no content, with one difference: the loop drops it from `messages` and keeps going. All three are the case in which no response follows the last results.